The dedicated Zoom Docs MCP connector in the Zoom plugin uses two scopes. `docs:write:import` enables Docs creation through the `create_file_with_content` tool, and `docs:read:export` enables Docs retrieval in Markdown through the `get_file_content` tool. The resulting token is exported under its own variable:

```bash
export ZOOM_DOCS_MCP_ACCESS_TOKEN="YOUR_DOCS_ACCESS_TOKEN"
```

Zoom Whiteboard MCP uses a separate scope set, which the plugin's whiteboard skill covers.